**Q: I always start Claude Code from `packages/api` in our monorepo. Skills at the repo root get picked up fine, so I assumed the plugin in the root `.claude/skills/` would be found the same way. It isn't. How come?**

Plugins follow a stricter lookup rule than plain skills and commands. Claude Code searches parent directories for skills and commands, but for plugins it reads only the `.claude/skills/` of the session's primary working directory. Starting in a subdirectory therefore leaves a plugin at the repository root unloaded.

Launch Claude Code from the repository root. On v2.1.246 or later, you can instead move the running session to the root with `/cd`.